A developer is drafting a proposal that would break compatibility for existing Model Context Protocol (MCP) implementations. He knows a Maintainer with merge rights in one SDK and assumes her approval will settle it. It will not, because approving breaking changes is a privilege of the Core Maintainers, MCP's project-wide technical leadership.

Core Maintainers vote on SEPs (Specification Enhancement Proposals) and on governance matters. They approve new Maintainers, breaking changes and major revisions of the specification. Their access is also wider: a Maintainer has merge rights in the areas she owns, while a Core Maintainer holds administrative rights on all MCP repositories. To find out who currently has the role, the developer can read `MAINTAINERS.md` in the `modelcontextprotocol/modelcontextprotocol` repository, where Core Maintainers are listed.